Sales beat the plan by $28,000, yet the commercial director of a kitchenware brand knows her team discounted heavily. She wants to separate the gain from selling more units from the loss caused by charging less.

The variance-analysis skill in Anthropic's finance plugin (repository anthropics/knowledge-work-plugins) handles this with price/volume decomposition, which it calls the most fundamental variance decomposition. It applies to revenue, cost of goods, and any metric expressible as Price x Volume.

```
Volume Effect  = (Actual Volume - Budget Volume) x Budget Price
Price Effect   = (Actual Price - Budget Price) x Actual Volume
```

Her numbers match the skill's worked example. Budget was 10,000 units at $50 ($500,000), and actual was 11,000 units at $48 ($528,000). The volume effect is +1,000 units x $50 = +$50,000, which is favorable. The price effect is -$2 x 11,000 units = -$22,000, which is unfavorable. Together they net to +$28,000.